One way to judge translation rules is to compare a translator that follows them with a translator that has never been told about them, keeping the two in separate contexts and having a diff inspector convert each difference into a verdict on a rule. The Claude Code Migration Kit calls this the bakeoff. A separate question, whether the production pipeline obeys the rules when run exactly as the parallel fan-out will run it, is answered by the kit's pilot, where output quality is not what gets graded. Together they make up Step 2.